A small team building a recipe app stops its content agent before a long holiday. They come back, switch the agent on again, and soon find that an old session's drafts have vanished. They had believed the clock stood still while the agent was stopped.

On a self-hosted Claude Managed Agents server, a session's idle time can keep counting while its agent is paused. A session that is past its idle limit can therefore lose its `/workspace` volume soon after the agent is unpaused.

The remedy is to reset the idle time first. An administrator waits until the agent's status is `paused`, sends an update session request with no changes to each session that is idle or `paused`, and does so just before unpausing. The relevant setting is `CMA_SANDBOX_WORKSPACE_KEEP` on Docker Compose and `dispatcher.retentionDays` on Kubernetes.